Chen leads a team building a slide-outline generator in which Claude passes each outline to a tool. Testers say the progress panel stalls and jumps, and an engineer would like to begin laying out early sections before the call is finished. Chen has to decide whether to change how the arguments stream.

Fine-grained tool calling in the Claude API, which disables API-side JSON validation and its buffering, is worth considering when:

- users need real-time progress on tool argument generation
- the application should start processing partial tool results as quickly as possible
- buffering delays harm the user experience
- the developers are comfortable implementing robust JSON error handling

The complaints and the engineer's request match the first three points. The fourth is the condition Chen must confirm, because invalid JSON can reach the application. If the team accepts that work, they set `eager_input_streaming` to `True` on the tool.